**Finding where everything is changed after launch**

Farah inherited the company's Slack assistant from a colleague who set it up and then moved teams. She has a list of adjustments and no idea where the controls are.

The assistant is Claude Tag, offered on Team and Enterprise plans, and after launch it is managed at `claude.ai/admin-settings/claude-tag`. The page has two parts. At the top sit organization-wide settings such as **Enable Claude Tag in Slack**, **Direct messages**, and **Model**.

Lower down, **Claude's access** holds what Claude can reach, split into five tabs:

* **Bundles**
* **Claude's connectors**
* **Personal connectors**
* **Skills and plugins**
* **Channels**

For a change that concerns the whole organization, such as the default model, Farah looks at the top. For a question of which tools or channels Claude works with, she opens the matching tab.